Dmitri automates everything at his game studio. He is writing an onboarding script that should give each new team its own collection of Claude Plugins, hook it up to the team's Git repository, and remove it when the project ships. He keeps searching for the API calls that do those three things.

Those steps happen in claude.ai. Plugin marketplaces, the containers that Plugins live in, are created, connected to a repository and deleted there, not through the Plugins API. Dmitri's onboarding plan therefore needs these steps done in claude.ai.

His script can still check the result. `GET /v1/organizations/plugin_marketplaces` (List Plugin Marketplaces) returns the organization's marketplaces and members' personal ones, newest first. The Plugins API is for Claude Enterprise organizations only, excluding those with HIPAA readiness enabled, and is not available to Claude Platform (Claude Console) organizations.